# The Zoom Meeting SDK for Windows: Purpose and Architecture

The Zoom Meeting SDK for Windows is a native C++ SDK that embeds Zoom meetings into Windows desktop applications. It supports a custom UI architecture with raw video and audio data, headless bots, and deep integration with meeting features. The description here follows the zoom-meeting-sdk-windows skill, which belongs to the partner-built Zoom plugin in Anthropic's knowledge-work-plugins GitHub repository, at `partner-built/zoom-plugin/skills/meeting-sdk/windows/SKILL.md`. That skill covers the SDK's architecture patterns and the handling of the Windows message loop.

## What the SDK is built for

The skill names four uses. The first is the native Windows desktop application, with full control over the UI. The second is the headless bot, a program that joins a meeting without any UI. Raw media access is the third, and it means capturing or sending audio and video streams. The fourth is recording, either locally or to the cloud.

## One pattern for every feature

According to the skill, the SDK exposes each feature through the same three steps. In the code below, `[Feature]` is a placeholder for the name of the feature.

1. The application obtains the feature's controller, which is a singleton: `meetingService->Get[Feature]Controller()`.
2. It implements an event listener: `class MyListener : public I[Feature]Event { ... }`.
3. It registers the listener with `controller->SetEvent(listener)` and then calls the controller's methods.

The skill calls this pattern universal and says that it holds for all 35+ features. Those it lists by name are audio, video, chat, recording, participants, screen sharing, breakout rooms, webinars, Q&A, polling and whiteboard.